Before committing a sprint to it, the lead on a crossword-construction tool asks three questions about having one Claude agent direct several others: how mature is this, what must requests include, and where can it run?

The feature is multiagent orchestration in Claude Managed Agents, where agents work in parallel with isolated context inside one session. It is in beta on every model, and it requires the `managed-agents-2026-04-01` beta header. Four platforms offer it:

| Platform | Status |
| --- | --- |
| Claude API | Beta |
| Claude Platform on AWS | Beta |
| Claude Models on Google Cloud (Anthropic managed) | Beta |
| Amazon Bedrock | Beta, `coordinator` type only, no advisor models |

The last row matters if the design includes workflow runs, self-defined subagents or an advisor model. The first two need the `multiagent_20261001` type, and neither that type nor an advisor is available on Amazon Bedrock. Choosing a different model doesn't lift the beta status.